Rina maintains a payments library, and her team keeps its naming rules and test conventions in a CLAUDE.md file at the repository root. After she tidied the options of her TypeScript agent, built on the Claude Agent SDK, the agent stopped seeing those rules. She had written `settingSources: []`.

An empty `settingSources` array means CLAUDE.md is not loaded. The option, spelled `setting_sources` in Python, lists the levels the SDK reads from, and it must include the level where the file lives. `"project"` loads `CLAUDE.md` or `.claude/CLAUDE.md` from the working directory, and `"user"` loads `~/.claude/CLAUDE.md`. Default `query()` options enable both, so the issue arises only when the option is set explicitly. Rina's file is project-level, so she needs:

```typescript
const options = { settingSources: ["project"] };
```

A Python agent would use `ClaudeAgentOptions(setting_sources=["project"])`.